On Claude Sonnet 5.5, a literature-survey agent reliably jotted down key findings just before its old search results were wiped. On Claude Opus 5.6, the same agent sometimes reaches its final report without figures that it fetched early in the run.

The wiping is context editing, a beta feature that clears tool results from the conversation. Claude 5.5 and earlier models receive a warning before the clearing happens. Claude Opus 5.6 gets no such warning, so an agent that depended on that cue may not save anything first.

The developer should check whether the agent stores what it needs in time, for example by writing findings with the memory tool. If it doesn't, the fix is context editing's `exclude_tools` option: list there the tools that return the needed results, such as the paper-search tool.